**Is it safe to chain straight off `parsedOutput()` in the Claude PHP SDK, like `$message->parsedOutput()->name`?**

Not without a check. With structured outputs, where Claude's JSON follows a schema derived from your model class, `$message->parsedOutput()` returns an instance of that class when parsing succeeds. When parsing fails, it returns `null` or an error array. A null check alone would miss the array case, so narrow the type with `instanceof` before touching any field.

```php
use Anthropic\Lib\Concerns\StructuredOutputModelTrait;
use Anthropic\Lib\Contracts\StructuredOutputModel;

class ContactInfo implements StructuredOutputModel
{
    use StructuredOutputModelTrait;

    public string $name;
}

$client = new Client();
$message = $client->messages->create(
    maxTokens: 1024,
    messages: [['role' => 'user', 'content' => 'Extract the name: John Smith wants a demo.']],
    model: 'claude-opus-5-6',
    outputConfig: ['format' => ContactInfo::class],
);

$contact = $message->parsedOutput();
if ($contact instanceof ContactInfo) {
    echo $contact->name;
}
```